A fintech budgeting app's platform engineer names the deployment role `anthropic-efs-deployer` so teammates can tell what it is for. With that name, the role's requests to the storage bucket get denied.

The cause is the bucket policy in the Enterprise Frontier Safeguards (EFS) CloudFormation template. It refuses any IAM role whose name begins with `anthropic-efs-`. The only roles let through are those in the same AWS account, with no path, whose names begin with `anthropic-efs-<RoleDigest value>-`. `RoleDigest` is the 20-character value that makes this stack's role names its own.

Since the bucket policy isn't to be edited after deployment, the fix lies in the role. Any role the company owns that needs the bucket, the deploying role included, keeps `anthropic-efs-` out of both its name and its path. A name like `storage-deployer` avoids the rule.